Rate chats is the setting that turns user feedback on or off for a Claude organization. It sits under Organization settings > Data and privacy. Anthropic's guidance for nonprofits on Team and Enterprise plans is to check how it is currently set, pick on or off, and note the choice in the organization's AI use policy, in the part that explains how Claude handles the organization's data.